How does a self-hosted sandbox worker for Claude Managed Agents (beta) know when to begin if nothing polls the queue continuously? A webhook tells it. Open the webhook settings in the Claude Console and define an endpoint that Anthropic can reach. The handler behind that endpoint, written with the Python, TypeScript, or Go SDK, launches the worker when a delivery arrives; the `ant` CLI has no webhook-triggered mode. The event type that the endpoint listens for is `session.status_run_started`.